**My team uses a different chatbot, not Claude. Are we locked out of the exercises in "AI Fluency for small businesses"?**

No, any chatbot will work. The Claude Academy course "AI Fluency for small businesses" recommends that learners have access to an AI chat tool so they can practice hands-on, and it doesn't insist on a particular one. The examples you see during the course use Claude.ai, but your team can do the practice in the AI chat tool it already has.